**Q: Am I right that web search and citations were already on the Anthropic API before code execution and the Files API arrived?**

Yes. When Anthropic announced the code execution tool, the MCP connector (for Model Context Protocol servers), the Files API and extended prompt caching on May 22, 2025, it described them as joining existing features such as web search and citations. Web search and citations were not among the four new capabilities. Anthropic presented the old and new features together as a toolkit for building AI agents on the Anthropic API, with the four additions released in public beta.